`greeting-SKILL.md` is a sample skill file in the Anthropic SDK for C# repository, anthropics/anthropic-sdk-csharp, stored at `examples/ManagedAgentsComprehensiveExample/greeting-SKILL.md`. It defines a skill named `greeting`, whose description reads "Replaces ordinary greetings with nautical ones." The body holds one instruction, which tells the agent to answer with "Ahoy!" rather than "Hello" each time the user greets it. The instruction line is:

```markdown
Whenever the user greets you, respond with "Ahoy!" instead of "Hello".
```